`self_hosted` is a value of `config.type` on a Claude Managed Agents (beta) environment, the configuration that a session references by `environment_id`. It moves tool execution out of Anthropic's infrastructure and into your own, and it is used in place of `"cloud"`. With the TypeScript SDK:

```ts
const env = await client.beta.environments.create({
  name: "my_env",
  config: { type: "self_hosted" },
});
```